# Five misconceptions about Claude for Foundation Models

Claude for Foundation Models is a beta Swift package that makes Claude available in Apple's Foundation Models framework on the OS 27 betas.

**"Adding Claude means dropping Apple's on-device model."** Both work through `LanguageModelSession`, and swapping the `model:` argument selects one. The on-device model suits lightweight tasks and is fast, private and usable offline. Claude is the step up for larger context, frontier reasoning, or server-side tools such as web search and code execution.

**"The package infers what an unknown model supports."** It deliberately never guesses. Compiled-in `ClaudeModel` constants come with the right capabilities, while other IDs need a declaration (`auth` is the app's credential):

```swift
let model = ClaudeModel(
  id: "claude-experimental-x",
  capabilities: .init(samplingParams: false, effortLevels: [.low, .high])
)
ClaudeLanguageModel(name: model, auth: auth)
```

**"A per-request reasoning hint beats `fixedEffort:`."** The reverse holds. `ClaudeLanguageModel(name: .opus5_5, auth: auth, fixedEffort: .xhigh)` pins the effort level for every request and takes precedence over the framework's hints. The model must accept the level. Each `ClaudeModel` declares which of `low`, `medium`, `high`, `xhigh` and `max` it takes, and some models take none.

**"Shipping without an API key requires a proxy."** App Attest authentication needs neither. Each installation proves through Apple's App Attest service that it is a genuine, unmodified build of the registered app, and Anthropic issues a short-lived token billed to your workspace. The app must send its requests to the Claude API at `api.anthropic.com`.

**"An App Attest token identifies the user."** It holds no end-user identity, so the app handles per-user logic. The token is workspace-scoped, lasts 1 hour, and can only send messages and count tokens.